`client.beta().agents()` is the entry point to the beta Managed Agents API for agents in the Anthropic Java SDK and the Anthropic Rust SDK. Each step is a method call, so the parentheses are part of the syntax. The related Java classes and Rust types have names matching `BetaManagedAgents*`, where the asterisk stands for the rest of the name.

```
client.beta().agents()
```